On Friday afternoon, a developer of pharmacy inventory software sees a reassuring entry in the agent server's log. The `git push ref` line shows an `outcome` of `ok`, so she is ready to mark the task as finished and tell her team that the fix is waiting for review.

That log entry isn't proof. On a self-hosted Claude Managed Agents server, the `git push ref` log line can show an `outcome` of `ok` even for a push that the Git host rejected. The reliable check is on the host itself. Before treating the agent's work as saved, she opens the branch on her Git host and confirms that the agent's changes are there.